**Right content, wrong layout in a Claude response**

Sometimes Claude grasps a request yet lays out the answer differently from what you pictured. The request came across, while the presentation did not. Giving Claude a sample of the layout makes the target visible, and spelling out the structure serves the same purpose: "Use bullet points with bold headers for each section" names the elements you expect. This way of fixing a missed format is summed up as "show, don't just tell."